A receipt-scanning budget app asks Claude for answers in a fixed shape. One module describes that shape with a model class, and another spells it out as a hand-written dictionary. Both use the same argument name, so a search before upgrading the `anthropic` Python SDK from 0.x to 1.x returns them mixed together.

```bash
rg -n -F "output_format" src/
```

The value after the equals sign separates the hits. The helper argument `output_format=Model`, which takes a model class, is unchanged in 1.x and needs no edit. Raw `output_format={...}` dicts are the uses that the upgrade affects, and they go on the edit checklist. A blanket rename of `output_format` would therefore alter the helper calls that are already correct, so each hit is read and classified individually before anything changes.